**While debugging I want a Claude Managed Agents session with the agent's MCP servers disconnected. Is emptying `mcp_servers` enough?**

It's enough only if the session's tool list no longer points at those servers. In Claude Managed Agents (beta), an `mcp_toolset` is an entry in `tools` that references an MCP server. Clearing `mcp_servers` returns a 400 error when the session's effective `tools` still includes an `mcp_toolset` for one of the agent's servers.

Handle both fields in one `agent_with_overrides` object: send `tools` without those entries, and clear `mcp_servers`. The `tools` value replaces the agent's list in full, so it must contain every tool you're keeping. In this Python example, `remaining_tools` holds that list:

```python
session = client.beta.sessions.create(
    agent={
        "type": "agent_with_overrides",
        "id": agent.id,
        "tools": remaining_tools,
        "mcp_servers": [],
    },
    environment_id=environment.id,
)
```